# Walkthrough: following the data through one Claude Messages API agent

Consider an agent that calls `/v1/messages`, edits files, runs commands, keeps notes and emits traces. Each step below names where the data sits and how the feature is rated for zero data retention (ZDR, meaning both Legacy ZDR and the beta EFS ZDR) and for HIPAA readiness.

1. **It edits a file and runs a command.** The `text_editor` and `bash` tools are client-side tools, so the work happens in your environment. Both are ZDR eligible and HIPAA eligible.
2. **It could run code through `code_execution` instead.** That swap changes both ratings to No, and the container data is retained for up to 30 days.
3. **It saves a note.** The `memory` tool uses client-side storage, which leaves data retention under your control. It qualifies for Legacy ZDR, EFS ZDR and HIPAA readiness.
4. **It trims its context.** Context editing, set through `context_management`, applies tool use clearing and thinking clearing in real time. It is ZDR eligible and not HIPAA eligible.
5. **It leaves a tool call running.** Async tools carry the same pair of ratings, ZDR yes and HIPAA no. The ZDR rating holds when the request doesn't use a message thread (`thread`).
6. **It emits spans.** OpenTelemetry export is ZDR eligible, with each span taking the ZDR eligibility of the feature that produced it. SDK spans go directly from your environment to your exporter. Once delivered, the data is outside Anthropic, held by the service you chose under that service's retention and access controls. The feature is not HIPAA eligible, although HIPAA organizations can export metadata.